Ravi runs infrastructure for an online bookshop hosted on Google Cloud, with source code in GitLab. He plans to add an AI coding job to the pipelines and, to save time, thought of reusing the broad service account that handles deployments.

Claude Code GitLab CI/CD, a beta integration maintained by GitLab, can run on Google Cloud's Agent Platform, and its prerequisites call for something narrower than that shared account. Ravi needs:

1. A Google Cloud project with Google Cloud's Agent Platform API enabled and Workload Identity Federation configured to trust GitLab OIDC. Workload Identity Federation is what allows a GitLab CI job to impersonate a service account without stored keys.
2. A dedicated service account that holds only the required Google Cloud's Agent Platform roles.

He also defines the GitLab CI/CD variables `GCP_WORKLOAD_IDENTITY_PROVIDER`, `GCP_SERVICE_ACCOUNT` and `GCP_PROJECT_ID`.